A graduate student who records supervision meetings wants to see the names of the actions a local meeting-memory plugin offers before deciding whether it fits her routine.

The Claude marketplace listing for Minutes Conversation Memory counts 34 tools, and those it names can be sorted into three groups.

Capture:
```
start_recording  stop_recording  start_dictation  stop_dictation
start_live_transcript  process_audio  add_note
get_status  list_processing_jobs
```

Retrieval:
```
list_meetings  search_meetings  get_meeting  search_context
get_moment  get_screen_context  activity_summary
```

People and analysis:
```
get_person_profile  relationship_map  track_commitments
research_topic  consistency_report  get_meeting_insights
list_voices  confirm_speaker
```

For her supervision meetings, the names closest to her routine are `start_recording` and `stop_recording` among the capture tools, `search_meetings` and `get_meeting` among the retrieval tools, and `track_commitments` among the people and analysis tools.